An analyst wants to work on her department's reporting server through an SSH session in Claude Desktop, but Desktop refuses the server's host key. She tries `ssh` in a terminal, and it refuses the unknown key outright, without asking whether to continue.

The way forward is to add the key by hand to her `known_hosts` file, where `ssh` keeps saved host keys. She notes the name in `ssh`'s message, which can be a jump host rather than the reporting server, and gets that machine's `known_hosts` line from whoever manages it. She must not fetch the line over the connection that she is checking.

She adds the line to her `known_hosts` file, using the name from `ssh`'s message as the line's hostname, and runs `ssh` again. When `ssh` accepts the key, she tries again in Claude Desktop.